Updating an existing deal registration in the Zoom Commerce API is a PATCH request, listed under the run-together operation ID `Updatesanexistingdealregistration`. Reading a deal registration's details by registration number is a GET request, listed as `getDealRegDetails`. The Zoom plugin's Commerce reference in the anthropics/knowledge-work-plugins repository shows both operations on one path template, `/commerce/deal_registrations/{dealRegKey}`.